# Troubleshooting: hooks and settings when a program drives Claude Code

These entries cover messages that appear when an app or script starts Claude Code, passes it settings, or connects it to a hook server.

**Symptom:** `Not a Boolean, but it can still turn off hooks and block command-sourced plugins`, or `sent a non-Boolean disableAllHooks`.
**Cause:** The app that launched Claude Code passed `disableAllHooks` in the wrong form. As the first message states, the bad value is not harmless, since it can still switch hooks off and block command-sourced plugins.
**Fix:** Ask that app's developer to send `true` or `false` with no quotes around it.

**Symptom:** An HTTP hook, meaning a hook that sends a request to a server, reports `It went directly, not through your proxy`.
**Fix:** Confirm that the hook's server is running on your machine. Alternatively, apply the fix that the message itself describes.

**Symptom:** `apply_flag_settings: nothing in this request was applied and earlier settings stay in force. Fix or remove these invalid settings and send it again`.
**Cause:** A call to `applyFlagSettings()` included invalid settings. Claude Code rejected the whole request, valid entries included, and kept the settings that were active before.
**Fix:** Correct or delete the invalid entries, then resend the request.

**Symptom:** A run started with the `-p` flag prints `These settings files have errors`, `did not load, so nothing in them is in effect`, or `These settings entries were skipped`.
**Cause:** The run has broken settings. The wording indicates the scope: the second message concerns files that did not load at all, while the third concerns individual entries that were skipped.